Several async tools errors in the Claude Messages API, including `was sent after the call ended` and `cannot be mixed with other content`, are fixed by taking something out of the request: a surplus result in the first case, the blocks beside `tool_reference` blocks in the second. Whatever is taken out never reaches Claude. If Claude still needs that output, return it from a later tool call, such as a call to a tool that reports the work's status.